**Q: I heard Claude can now show apps like Slack or Asana inside the chat itself. What is that feature, and when did it arrive?**

The feature is called interactive connectors, and Anthropic announced it for Claude on January 26, 2026. It runs on MCP Apps, an extension to the Model Context Protocol (MCP), the open standard for connecting tools to AI applications. An interactive connector lets you open a work tool and interact with it directly inside a Claude conversation. Anthropic gave three headline examples: building and updating project timelines in Asana, drafting, editing and sending Slack messages in a formatted preview, and visualizing ideas as diagrams in Figma. All of these happen without switching tabs.